Over a year, Tobias's mobile team had written dozens of specialised helpers for Claude Code: one for release notes, one for accessibility checks, one for each backend service. One morning a warning appeared, and Tobias feared that some helpers had been dropped:

```text
Agent descriptions are over the 15.0k-token limit (~16.2k tokens) · ask Claude to trim agent descriptions in .claude/agents/
```

Those helpers are subagents, and none was lost. Claude Code still loads every agent when it shows this warning. The message, which has the short form `agent descriptions are too long`, means that the combined descriptions of the subagents exceed an estimated 15,000 tokens. Each agent contributes its name plus the `description` field in its file's frontmatter. Built-in subagents are left out of the total, so the figure of about 16.2k tokens came from agents other than those. Shorter descriptions or fewer agent files bring it down.